**Q: I've built multi-agent systems on big orchestration frameworks. Why did Caylent go with the Claude Agent SDK for Accelerate instead?**

According to Anthropic's case study, heavier orchestration frameworks added abstraction that Caylent's pipelines didn't need. The Claude Agent SDK, a collection of tools for building agents on top of Claude Code, let the team define agent behavior directly in markdown. As a result, orchestration logic lives in prompts rather than in application code.

The Caylent team said this made Accelerate, its agentic delivery system, "faster to build, easier to iterate, and simpler to debug." Accelerate's first version had run on a homegrown harness whose custom orchestration code was hard to maintain and slow to extend.